**Q: I've been using Claude Opus 4.7 for a while. What is Opus 4.8 supposed to be better at, and what do I call it in my code?**

Anthropic's changelog entry for Claude Opus 4.8 describes it as a step up from Claude Opus 4.7 in four areas: coding, reasoning, agentic skills and practical knowledge work. These improvements are Anthropic's own description of the model. The changelog also says that the gains come at the same price as Opus 4.7, so moving from one to the other does not change the per-token rate.

The model ID, the string that identifies the model in a request, is:

```
claude-opus-4-8
```

The version number appears in the ID with a hyphen (`4-8`), not a period.